**Retirement of Dispatch in Claude Cowork**

Dispatch, the feature that let users assign Claude tasks from their phone, is retired in Claude Cowork, according to an Anthropic update dated December 11, 2026. The same update says that Claude Cowork can now run in the cloud. As a result, users can start tasks and check on them from web, desktop or mobile.